# Worked example: from raw material to a plan and a deck in Claude Cowork

Maggie Flinn, Lead Program Manager at HubSpot, described her drafting method in a Claude customer Q&A: she gives Claude Cowork the raw materials and a clear ask, then refines the result over several rounds.

**The roadmap.** Her parameters for an enablement roadmap were quarterly goals, monthly milestones and a focus on user engagement across HubSpot's AI tools. She added background on team structure, adoption data and governance needs. The draft had six pillars, phased goals across the full year and specific deliverables on timelines, moving from foundation to scale to optimization. Flinn said the structural thinking is what saves the most time, because sequencing parallel workstreams would normally take her hours.

**The deck.** For an executive deck she uploads raw analysis from a tool rollout and writes a request like this one:

> "8 slides, cut the granular data, spotlight adoption momentum, end with three asks."

A narrative arc comes back with speaker notes and strategically placed data points. She rated structure and framing as usually 80 to 90% usable. Her rework goes to what needs her own context, such as testing whether the asks are realistic under actual resourcing constraints.

**The follow-ups.** Flinn does not run with the first output. She sends instructions such as "flag where I'm under-resourced" or "reframe this as an ask instead of a status update."

**A second estimate.** Her colleague Daniel Jacobson, Director of Product Management for Developer Products, gave a lower figure for his memos and decision docs: the first output is usually 60 to 70% of the final shape. Most of his revision is sharpening claims, removing hedge language and adding his own take. He said the path from idea to reviewable draft collapsed from two hours to twenty minutes.